Four identical header lines were pasted into every command in Bartholomew's setup script for an orchard's harvest-log assistant, and one copy had already drifted out of step with the rest.

A bash array keeps them in one place. For Claude Managed Agents (beta) over cURL, he defines `HEADERS` once, including the beta header `managed-agents-2026-04-01`, and expands it with `"${HEADERS[@]}"` when posting the agent's tool configuration:

```bash
export ANTHROPIC_API_KEY="your-api-key"

HEADERS=(
  -H "Content-Type: application/json"
  -H "x-api-key: $ANTHROPIC_API_KEY"
  -H "anthropic-version: 2026-10-21"
  -H "anthropic-beta: managed-agents-2026-04-01"
)

curl -X POST https://api.anthropic.com/v1/agents \
  "${HEADERS[@]}" \
  -d '{
    "name": "Harvest Log Agent",
    "model": "claude-opus-5-6",
    "tools": [
      {
        "type": "agent_toolset_20260401",
        "default_config": { "enabled": true, "permission_policy": { "type": "auto" } },
        "configs": [
          { "name": "bash", "enabled": false },
          { "name": "web_fetch", "enabled": false },
          { "name": "web_search", "enabled": false }
        ]
      }
    ]
  }'
```

The JSON after `-d` keeps the built-in `agent_toolset_20260401` toolset and turns three of its tools off. Its `auto` policy can pause a call for approval. Bartholomew answers `deny` when nobody is watching the run, and never answers `allow` to every paused call.